The dcf-model skill in Anthropic's financial-services repository defines Unlevered FCF (free cash flow) in its discounted cash flow model as NOPAT plus D&A, minus CapEx, minus the change in net working capital (NWC). D&A and CapEx are projected as a percentage of revenue, while the NWC change is a percentage of the change in revenue. In the template, row 29 is revenue and `$E$21`, `$E$22` and `$E$23` hold the three assumptions:

```
D&A            =E29*$E$21
CapEx          =E29*$E$22
Δ NWC          =(E29-D29)*$E$23
Unlevered FCF  =E57+E58-E60-E62
```